A volunteer coordinator at a food bank suspects that one of her Slack channels, set up for weekend drivers, has fallen out of use. If she includes it in a summary of several channels and nobody has posted lately, she wonders what she will see for it.

The channel-digest command of the partner-built Slack plugin, found in the GitHub repository anthropics/knowledge-work-plugins, covers that case. The command builds a digest of recent activity from a comma-separated list of channel names. When a channel has no recent activity, it tells Claude to note that the channel has been quiet and to mention when the last message was posted.

That second part has a condition: the time of the last message is mentioned only if it is visible. She can list the drivers' channel alongside the others, and the instructions call for it to be reported as quiet.